**An unrecognized `kid` and the key set of a customer issuer**

An unrecognized `kid` in a Claude Managed Agents workload authorization grant tells the authorization server to refresh its key set. The grant is a short-lived JWT (the feature is in beta), and `kid` in its header identifies the issuer's key for checking the signature. Anthropic rotates these signing keys, so a value the server has never seen is a reason to fetch the set again from `jwks_uri`, provided `iss` matches a stored customer issuer. Regular refreshes are needed as well, whether or not a new value has appeared.